`assignCallingPlanToRoom` and `unassignCallingPlanFromRoom` are the Zoom Phone API operations for a Zoom Room's calling plans. The former is a POST that assigns calling plans to the room given by `{roomId}`. The latter is a DELETE that removes a calling plan from the room, and its path adds a second parameter, `{type}`. Both belong to the Zoom Rooms tag in the Phone reference of the Zoom plugin's rest-api skill (anthropics/knowledge-work-plugins).

```
POST   /phone/rooms/{roomId}/calling_plans
DELETE /phone/rooms/{roomId}/calling_plans/{type}
```